**Claims in an EKS projected service-account token**

The EKS projected service-account token used for Claude API Workload Identity Federation is a JSON Web Token (JWT) signed by the cluster's OIDC issuer, which appears as `iss`. Its `sub` follows the Kubernetes convention `system:serviceaccount:<namespace>:<service-account-name>`. The `aud` claim holds the Anthropic audience, `kubernetes.io` describes the namespace and service account, and `exp`, `iat` and `jti` are present too.

```json
{
  "iss": "https://oidc.eks.us-west-2.amazonaws.com/id/6FA42E7BFDE8549CB...",
  "sub": "system:serviceaccount:inference:inference-worker",
  "aud": ["https://api.anthropic.com"],
  "kubernetes.io": {
    "namespace": "inference",
    "serviceaccount": { "name": "inference-worker", "uid": "..." }
  },
  "exp": 1775524120,
  "iat": 1775523520,
  "jti": "..."
}
```